**Starting a Managed Agents setup from Claude Code**

There are two starting points for this kind of setup: a web page that describes a Managed Agents pattern, or a Console quickstart template. On October 5, 2026, version 2.1.290 of Claude Code added support for both. A page's pattern is turned into `ant apply` files, while a template is built using the `ant` CLI. One command handles both, with the argument being either the URL or the template's name:

```text
/claude-api managed-agents-onboard deep-researcher
```